# Before and after: repairing four Claude `thinking` objects

Each pair shows a `thinking` value from a Messages API request and its correction.

**1. Claude Sonnet 5.5.** The type `"between_tools"` skips up-front thinking and returns progress updates with text. It takes no other fields, so adding `display` causes a 400 error. The fixed version works at `low`, `medium`, or `high` effort, fails at `xhigh` or `max`, and is accepted by no other model.

```json
{"type": "between_tools", "display": "summarized"}
{"type": "between_tools"}
```

**2. Claude Opus 4.8.** Combining `display` with `"disabled"` returns the same error. Only `"adaptive"` and `"enabled"` take `display` or `block_binding`. The latter is part of preserved thinking and needs the `thinking-binding-controls-2026-08-01` beta.

```json
{"type": "disabled", "display": "omitted"}
{"type": "disabled"}
```

**3. Claude Opus 4.7.** Extended thinking (`"enabled"`), which thinks against a token budget, is deprecated. Opus 4.7 rejects it with a 400 error, as do Opus 4.8, Opus 5, Sonnet 5, and Haiku 5.5, among others. It runs only on Mythos Preview, Opus 4.6, Sonnet 4.6, Opus 4.5, and Haiku 4.5, always with `budget_tokens`.

```json
{"type": "enabled", "budget_tokens": 10000}
{"type": "adaptive"}
```

**4. Claude Sonnet 4.6.** The `"enabled"` object from pair 3 is accepted here, but it is deprecated on this model and on Opus 4.6. Where both types work, namely Sonnet 4.6, Opus 4.6, and Mythos Preview, `"adaptive"` is the one to use, so the same replacement applies.